An app that streams Claude Opus 5.6 or Claude Sonnet 5.6 may need to tell users what the model is busy with during its reasoning. Summaries don't serve that need on these models, since `display: "summarized"` yields a pause with no text until the block's reasoning ends. The Claude API option for this case is thinking titles: the request uses `display: "titles"` instead, and the titles arrive in `thinking_delta` stream events.